**Only five people need the Slides template. My plan is to leave it off for the organization and switch it on in their custom role. Will that work on Claude Enterprise?**

It won't. The organization setting must be on before custom roles can control per-user access, even when only some users need the feature. If a feature is off at the organization level, no one can use it, whatever their role. The organization setting is the main switch, and custom roles are the per-user switches underneath it. Turn on Slides under Templates in Organization settings > Artifacts, then use custom roles so that only those five users have the Slides capability.